In a driving-school quiz editor, an instructor pastes twenty questions and writes, "Put the correct answer of question 1 in bold." She expects all twenty to change. Claude Sonnet 5, running at `low` effort, bolds one answer and leaves the typos she never mentioned alone.

Nothing is broken. Claude Sonnet 5 interprets prompts literally and explicitly, particularly at lower effort levels. It does not silently generalize an instruction from one item to another, and it does not infer requests that nobody made.

For an instruction to apply broadly, the prompt must state the scope. The pattern looks like this:

```text
Apply this formatting to every section, not just the first one.
```

The quiz editor's developer can word it as "Bold the correct answer in every question, not just question 1," and add a separate request if typos should be fixed too.